Right after Claude finishes describing a warbler, a birdwatching app learns that the user has walked into a different nature reserve. The developer would like to record the new location immediately, beneath Claude's reply.

On the Claude API, injected state like this fits a mid-conversation system message, a `{"role": "system", ...}` entry in `messages` on a model that supports the feature. What comes before that entry is restricted, though. It may follow an `assistant` message only when that assistant message ends in server-tool use. In every other case it has to follow a user message.

The warbler description is an ordinary text reply, so the exception does not apply. The app holds the location until the birder writes again and adds it afterwards:

```python
messages = history + [  # ends with Claude's text reply
    {"role": "user", "content": "What is singing now?"},
    {"role": "system", "content": "The user is now in the wetland reserve."},
]
```